Claude for nonprofits comes on two plans, Team and Enterprise, each offered at nonprofit pricing. Either plan gives access to the same models as the standard Claude Team and Enterprise plans. For teams under 150, the minimum is 2 seats. Current prices are listed on Anthropic's nonprofit solutions page.